Converting to Word for an edit, changing tools for a merge, paying more for a translation and hunting through folders for a file are four ways that PDF work gets slow, by the account of one Claude marketplace listing. Its proposed fix is to gather those jobs into a single chat with Claude. The argument belongs to the listing for PDF.net, the plugin that connects pdf.net to Claude.